**Q: One service, Zoom webhooks from many customer accounts. How would that be laid out with Rivet?**

The rivet-sdk skill in the partner-built Zoom plugin (anthropics/knowledge-work-plugins) calls this a multi-tenant event router. It uses one or more Rivet modules together with external token and state stores. The flow has four steps:

1. Receive the webhook.
2. Resolve the tenant and token context.
3. Execute the routed API action.
4. Persist audit and retry state.

Tenant and token resolution comes before any API action, and audit and retry state is saved as the last step. The scenario does not name specific Rivet clients. It specifies only "one or more" modules, along with the external stores.